`allowedProviders` is a managed setting that Claude Code 2.1.285 added on September 29, 2026. It limits which API providers a machine may use for Claude Code. The providers it covers are the Anthropic API, a custom endpoint, Bedrock, Mantle, Vertex AI, Foundry, Claude Platform on AWS, and a Cloud gateway. It is set in managed settings.